A drift detector at a fintech startup checks whether `current_value` equals "On" to decide if a Claude setting has changed. That comparison depends on English display text whose wording can change.

The Compliance API's Security posture results response offers a sturdier route through `setting_name`. This field is the `name` of the entry in the organization's effective settings that the control reads. To compare values in code, the detector looks up `setting_name` in the effective settings of the same organization.

Three cases need handling. The field is `null` when the control reads no such entry:

```json
"id": "oauth_conditional_access",
"setting_name": null
```

The lookup can also find nothing even when a name is given. Finally, two controls can share one `setting_name`, so the detector should key its controls by `id` to avoid overwriting one with another.